**`listen_addr`, `tls.cert_file`, `tls.key_file`, `routes`, `log_level` and `shutdown_timeout`**

These fields configure the proxy in MCP tunnels on Claude Platform (research preview).

- `listen_addr`: the address and port to listen on. Required.
- `tls.cert_file`: path to the server TLS certificate. Required.
- `tls.key_file`: path to the server TLS private key. Required.
- `routes`: map from subdomain or full hostname to upstream URL. Required.
- `log_level`: one of `debug`, `info`, `warn` or `error`. Defaults to `info`.
- `shutdown_timeout`: the wait allowed for in-flight requests during graceful shutdown. Defaults to `30s`.